A company runs a busy restaurant-reservation concierge and sizes its traffic by assuming each conversation has one call to Claude open at a time. The team plans to start summarizing long chats without making guests wait, and asks whether the summary calls affect that estimate.

They do. Background compaction, in beta on Claude Platform with the header `compact-2026-09-04` on select models, sends a compaction request (a call asking for a summary of the history) while normal turns continue. That request gets no special treatment: it counts against rate limits the same way any other request does. For as long as it runs, the application has two requests open together, the summary call and the conversation's own turn.

The team should include compaction requests in its rate-limit budget and let its client code handle two simultaneous calls for one conversation.